A meal planning app is moving its agent's tools from Anthropic-run containers to its own servers. The agent remembers each household's favorite dishes between chats, and the developer expects to rewrite how those notes are connected.

No rewrite of that step is needed. In Claude Managed Agents, sessions on a self-hosted environment attach memory stores, the Anthropic-held collections of memory files, exactly as cloud sessions do. The `resources` argument at session create lists them, with up to 8 stores per session. In Python its shape is:

```python
resources=[{"type": "memory_store", "memory_store_id": ..., "access": ...}]
```

An `access` value of `"read_only"` suits a shared recipe reference that the agent should only consult.

The worker side has conditions. A Python, TypeScript or Go SDK worker must serve the session so that stores get downloaded and synced. Self-hosted memory stores are unavailable on Claude Platform on AWS and on Claude Models on Google Cloud (Anthropic managed).